A landscaper wants an email telling past customers that spring slots are filling. He has no design in mind and wonders what he will get back.

Under the canva-creator skill in Anthropic's small-business plugin, Claude writes the entire email and Canva is not involved. The email has three parts. The subject is at most 50 characters, specific and free of clickbait; the skill notes that "Spring projects are booking up" beats "Don't miss out!" The preheader, the short line that accompanies the subject, is at most 90 characters and complements the subject without repeating it. The body is plain prose of 100-250 words: an opening line that earns the read, then 1-2 paragraphs of substance, a single clear CTA (call to action) and a sign-off.